Some safeguards in Anthropic's IP Counsel plugin are meant to survive any profile customization. Clearance confidence must keep appearing on `/clearance` output, and the `[verify]` tags on cited authorities, the source attribution tags and the `[review]` flag must stay in place. All are described as "load-bearing," and Claude is instructed to flag a change that would degrade them. This rule, headed "Flag guardrail degradation," belongs to the `/ip-legal:customize` skill of the ip-legal plugin in the claude-for-legal GitHub repository.